A retailer's architect is writing routing rules that say which data may go to which Claude workspace. One row of her template asks whether health records are allowed in the workspace that has Anthropic's safeguards program turned on.

The answer is no. Enterprise Frontier Safeguards (EFS), in beta on Claude Models on Google Cloud (Anthropic managed), is not a HIPAA-eligible service. A Business Associate Agreement (BAA) with Anthropic doesn't cover it either. Protected health information (PHI) must therefore never be sent to a workspace that uses EFS.

If a workload with PHI exists, its place is a separate organization with HIPAA readiness turned on. A second workspace in the same organization doesn't solve it, because an organization with HIPAA readiness turned on can't get EFS. Her rule reads: no PHI in EFS workspaces, and PHI workloads in their own organization.